**Installing the Bio-Research plugin**

The Bio-Research plugin, Anthropic's package of research tools for life science researchers, is set up with two commands. The first installs it from the anthropics/knowledge-work-plugins repository under the name `bio-research`, and the second shows which tools are available once it is installed:

```bash
# Install the plugin
/install anthropics/knowledge-work-plugins bio-research

# Run the start command to see available tools
/start
```